**Full TypeScript example of adaptive thinking with the Claude API?**

*Could someone show the request and how to print the thinking separately from the answer?*

Here is a call to Claude Opus 5.6 with adaptive thinking, summarized thinking text and `high` effort:

```typescript
import Anthropic from "@anthropic-ai/sdk";

const client = new Anthropic();

const response = await client.messages.create({
  model: "claude-opus-5-6",
  max_tokens: 16000,
  thinking: { type: "adaptive", display: "summarized" },
  output_config: { effort: "high" },
  messages: [{ role: "user", content: "What is 27 * 453?" }],
});

for (const block of response.content) {
  if (block.type === "thinking") {
    console.log("Thinking:", block.thinking);
  } else if (block.type === "text") {
    console.log("Response:", block.text);
  }
}
```

`response.content` is a list of typed blocks, so check `block.type` first. A `thinking` block keeps its content in `block.thinking`, and a `text` block keeps the answer in `block.text`. Without `display: "summarized"`, Opus 5.6 leaves the thinking text empty.